**Q: Once a remote MCP server hits `"failed"` in the Claude Agent SDK, it's gone until I do something about it, correct? And how many tries does it get first?**

It gets five reconnection attempts, and `"failed"` isn't necessarily final. After five attempts fail, a remote MCP (Model Context Protocol) server reports `"failed"`, or `"needs-auth"` when it needs authorizing again. A `"failed"` HTTP or SSE server can still return to `"connected"` without any call from you, because Claude Code keeps retrying in the background after a transient error.

To see the current state, call `mcpServerStatus()` in TypeScript or `ClaudeSDKClient.get_mcp_status()` in Python. A manual retry is also available through `reconnectMcpServer()` in TypeScript or `ClaudeSDKClient.reconnect_mcp_server()` in Python.